Anthropic's clinical-trial-protocol skill, part of the anthropics/life-sciences repository, states how a confidentiality breach is handled. The breach is reported to the sponsor, to the institutional review board (IRB) and to participants if identifiable. Mitigation measures are implemented. Relevant authorities are notified as well: OCR (the Office for Civil Rights) for HIPAA and the supervisory authority for GDPR.